Lena, a systems administrator at a logistics firm, wants Claude Tag to open pull requests for the warehouse software team. She goes to link the firm's GitHub organization and finds nothing to choose from. Her first guess is that she authorized with the wrong GitHub login.

The clue sits under the table in the **GitHub** section of **Organization settings > Git providers** (`claude.ai/admin-settings/source-control`). An **Enable GitHub integration** button there means the GitHub connector is off for her Claude organization, and while it is off, no accounts to link are listed. Clicking the button turns the connector on. Lena can then continue with linking, selecting **Link** next to the firm's organization if its row reads **Not linked**, provided she is both an owner of that GitHub organization and an Owner in the Claude organization.